**Q: If I remember right, the claims validation in the anthropics/healthcare fraud-detection skill wants ten digits for the billing NPI and five characters for the HCPCS code. Is that it?**

That's right. The format checks in the skill's per-payer `validate.sql` script are two regular expressions:

```sql
billing_npi ~ '^\d{10}$'
hcpcs ~ '^[A-Z0-9]{5}$'
```

The first requires `billing_npi` to be exactly ten digits. The second requires `hcpcs` to be exactly five characters, each an uppercase letter or a digit, so a lowercase letter doesn't match. Both patterns are anchored with `^` and `$`, which means the whole value must fit. These two columns are also among the required columns whose null rate the script checks.